McKinsey research is one piece of evidence in Anthropic's article "Building AI agents for financial services", published October 30, 2025. As Anthropic reported it, the research shows that financial institutions adopting AI agent workflows in fraud detection could generate productivity gains of 200 to 2,000 percent. The range is stated as a potential gain ("could generate"), and it applies to fraud detection.